A general counsel asks his team a blunt question about a pending lawsuit: what are we missing to prove this? A full table of evidence does not answer it directly. The claim-chart skill in the litigation-legal plugin of Anthropic's claude-for-legal GitHub repository adds a step in civil mode that does.

After mapping each element of the claim to its evidence, the skill has Claude produce a gap list headed "Elements with thin or no evidence." It calls this gap detection "the killer output" and says it is the point of the chart. The skill also limits what the list means. Gap detection "is not a conclusion about the merits"; it is "a map of where the case is light." When the general counsel sees damages on the list, he learns that the proof gathered so far is thin there, not that the company will lose.